A paralegal named Hana opens Word, enters the gateway URL and token that IT gave her, and can't finish signing in to Claude. The pane says it couldn't retrieve the list of models and asks her to type a name.

This is the "Enter model name" screen in the Claude for M365 add-in. Her firm's LLM gateway uses `gateway_api_format: anthropic`, the default format, and the add-in gets the model list from the gateway with `GET /v1/models`. The screen appears in two cases: the response lists no Claude models, or test requests to the listed models failed. Both cases say that the model list could not be retrieved, so the wording doesn't tell them apart.

IT can check the gateway's response. If it contains no Claude models, IT can either correct the list or give Hana a model ID to enter on the screen.